**I remember that only the `claude ultrareview` command cared whether the folder was trusted, and the slash command inside a session went ahead and ran git. Is that still how it works?**

That difference was removed in Claude Code 2.1.314, released on October 30, 2026. The release changed the `/ultrareview` slash command so that it checks workspace trust first and runs git only after that check. `claude ultrareview` already did this, so from 2.1.314 the two forms behave alike on this point: whichever way you start an ultrareview, workspace trust is checked before git runs.